Anthropic's single-agent-loop-kit advises writing the body of a skill, when a subagent is folded into the main agent, the way one would brief a capable colleague. The body should give the goal, the steps that are not obvious, and the reason behind each rule. Anything the model would do anyway is left out.